**One constant for cached-token pricing across all Claude models: safe to hardcode?**

Don't. The price of a prompt cache read on the Claude API is a multiple of the model's base input price, and the multiple depends on which model served the request:

| Model | Cache read price |
|---|---|
| Claude Fable 5.2, Claude Fable 5.1, Claude Mythos 5.2, Claude Mythos 5.1 | 0.025x |
| Claude Opus 5.6, Claude Opus 5.5, Claude Sonnet 5.6, Claude Sonnet 5.5 | 0.05x |
| Other models | 0.1x |

A hardcoded 0.1x would overstate read costs twofold on Claude Sonnet 5.6 and fourfold on Claude Fable 5.2. Key the multiplier by model in your cost code.